A tester working on a Claude for Legal plugin gets a passing result, then reads the run closely and sees that the task's own instructions never covered the tricky case. A plugin-wide safeguard stepped in and fixed the answer. He wonders whether to move on. The contributing guide in Anthropic's anthropics/claude-for-legal repository has a rule of thumb for this: "if a QA test passes only because a guardrail fired, add the behavior to the SKILL.md directly." `SKILL.md` is the file with one skill's step-by-step instructions, and the guardrails are the shared protections in the plugin's `CLAUDE.md`. So he edits the skill's `SKILL.md` to state the behavior and leaves the guardrail where it is, which the guide calls "belt and suspenders." After the edit, the skill carries the knowledge it needs on its own.